Turning "I don't know the metric" into "I know which governed model to aggregate from" is necessary when a question falls outside the semantic layer's defined metrics. Anthropic's analytics agent gets there by reasoning about which upstream models feed the concept, which ones are deprecated and which share grain, helped by table ranking based on number of references. The freshness and provenance signals shown in online validation rest on the same information. "How Anthropic enables self-service data analytics with Claude" (June 3, 2026) names this source of truth lineage and the transformation graph.